Even a server that ignores the conversation should consume it, because a transcript can run to megabytes. After that, allowing the request takes a 200 status, two response headers, and a small JSON body:

```python
class VerdictHandler(BaseHTTPRequestHandler):
    protocol_version = "HTTP/1.1"  # connection stays open between verdicts

    def do_POST(self):
        self.rfile.read(int(self.headers.get("Content-Length", 0)))
        verdict = b'{"action": "allow"}'
        self.send_response(200)
        self.send_header("Content-Type", "application/json")
        self.send_header("Content-Length", str(len(verdict)))
        self.end_headers()
        self.wfile.write(verdict)
```

This Python handler, built on `BaseHTTPRequestHandler` from `http.server`, is the core of a starter AI security server for Inference hooks, available only to Claude Enterprise organizations. It checks no signatures, a gap that must be closed ahead of enforcement.